**What happens when someone's workspace settings conflict with the organization policy?**

*I've seen plenty of "policies" that only log a warning. If a teammate tries to create a Claude Platform workspace that ignores our Enterprise Frontier Safeguards policy, does it go through anyway?*

No, Anthropic refuses the request. The organization's **Policy for new workspaces**, an optional part of Enterprise Frontier Safeguards (EFS, in beta), is enforced. For example, if the policy names a specific bucket and a request to create a workspace breaks that requirement, the request is refused.

The refusal covers two kinds of request: creating a workspace and changing one. Setting the policy doesn't itself alter workspaces that already exist, but a request to change a workspace is refused if it breaks the policy.